A logistics developer named Tomasz wants Claude to look up shipments, check warehouse stock and quote delivery dates. He is calling the raw Messages API, and for each of these functions he types out a description of its parameters as JSON Schema by hand. Every time a function changes, he edits the Python and then edits the matching schema.

Anthropic's Agent SDK for Python makes this part simpler. A tool, which is a capability that the model can choose to call, is defined there with the `@tool` decorator and Python types. Those two things take the place of the hand-written JSON Schema. For his shipment lookup, Tomasz would apply `@tool` to the implementation and express its inputs with Python types. The raw Messages API can still do the job, but there he keeps writing the schemas himself.